A car dealership group wants a gallery of the small tools that sales managers had Claude build in claude.ai, each with a link back to its conversation. The developer walked every chat's messages, found none of these items, and left a "source chat" column waiting to be filled.

When an artifact that Claude creates in a chat is a code artifact, its ID has the prefix `cart_` and it does not appear in any message's `artifacts` array. The Compliance API, for Claude Enterprise organizations, returns these through a separate endpoint, List code artifacts. The gallery should be populated from there.

The link back is the part that has to change: List code artifacts does not identify the chat that each code artifact came from. Its results cannot fill the "source chat" column, so the gallery should present code artifacts as a list of their own.